# Retrospective: the standards assistant that forgot last week

**Background.** Our team runs an assistant on the Claude API that answers questions about public technical specifications. It uses cite-then-fetch, the pairing of the web search and web fetch tools. Search brings up candidate URLs, Claude judges the snippets, and it fetches just the two or three promising pages. Specifications are long-form content that snippets can't capture, so having whole pages let the assistant cite exact passages without fetching every result. That part worked well.

**What went wrong.** On Monday the team settled with the assistant which edition of a specification to follow. The next week, in a new conversation, that decision was gone. Neither search nor fetch had failed. The fact had lived only in the context window, and it was lost when the window reset.

**Fix.** The memory tool gives Claude a place to write facts down and retrieve them later, and it suits any agent that has to recall prior sessions. A project assistant tracking earlier decisions is one example, and a support agent recalling a customer's past issues is another. We added one entry to the existing array:

```json
{
  "tools": [
    { "type": "web_search_20260209", "name": "web_search" },
    { "type": "web_fetch_20260209", "name": "web_fetch" },
    { "type": "memory_20250818", "name": "memory" }
  ]
}
```

Memory is orthogonal to the other tools: it carries state across conversations, while search and fetch keep doing the work and behave as before.

**Follow-up.** A colleague wants computed comparisons over search results. That is the research agent pattern, which pairs the same web search entry with `{ "type": "code_execution_20260521", "name": "code_execution" }`.